`UPGRADE-NOTES.md` is a file in a project that was upgraded from a classic project (the thread-less kind in claude.ai chat and Cowork) to the new public beta Projects, where Claude coordinates threads. It lists anything the upgrade skipped. The new project that contains it has copies of the original's instructions, files, and memory. The original classic project is archived, so the member has two projects afterward.